**Q: I'd like to script the Entra app registration that Claude API federation needs. Which Azure CLI commands do it?**

Three commands register the audience, meaning the resource that Microsoft Entra ID issues tokens for when Azure workloads use Workload Identity Federation with the Claude API:

```bash
APP_ID=$(az ad app create --display-name claude-api-federation --query appId -o tsv)

az ad app update --id "$APP_ID" \
  --identifier-uris "api://$APP_ID" \
  --set api.requestedAccessTokenVersion=2

az ad sp create --id "$APP_ID"
```

The first creates the app registration and stores its ID in `APP_ID`. The second sets the `api://<APP_ID>` identifier URI and requests v2.0 access tokens. The last creates the service principal, which makes the audience resolve in your tenant. Entra requires both the registration and the service principal before it will issue tokens.